"List the assumptions you changed and by how much" is the line in a Claude forecasting prompt that produces an assumptions log for each scenario. That log is the audit trail leadership asks for first. It works alongside the one-page memo Claude writes for the review: the log shows what was changed in the base, upside and downside cases, while the memo explains why they differ.